**How much credential work follows an MCP tunnel install?**

Tunnel tokens get rotated and server certificates expire, so a Helm-deployed MCP tunnel on Claude Platform, a research preview feature, needs recurring care. Who does it depends on how the chart was provisioned. If you want rotation handled atomically by an upgrade command and renewal run by a scheduled Kubernetes job, set up Workload Identity Federation; that mode is called programmatic access. Otherwise, expect Console clicks for tokens, `openssl` commands for certificates and hand-applied Secret updates, which together make up manual provisioning. Automatic renewal still has to be watched and confirmed.